# What "off" means in Claude Code environment variables

Claude Code's environment variables do not all read `0`, `false` or `none` in the same way. Four variables show the range.

**`false` as a switch.** `CLAUDE_CODE_SYNTAX_HIGHLIGHT=false` turns off syntax highlighting. It reaches diffs, code blocks and file previews, although before v2.1.339 only diffs were covered.

**`0` as "no deadline".** `CLAUDE_CODE_USER_DIALOG_TIMEOUT_MS` holds a number of milliseconds: the deadline for the dialogs that the `dialogExpiry` setting covers. The variable wins over the setting. A value of `0`, or any negative value, disables the deadline. Project and local settings cannot supply this variable, because Claude Code ignores it there.

**`0` and `false` as "on".** `CLAUDE_CODE_TMUX_TRUECOLOR` accepts any non-empty value as permission for 24-bit truecolor inside tmux, so `0` and `false` allow it just as `1` does. The default is a clamp to 256 colors whenever `$TMUX` is set, since an unconfigured tmux does not pass truecolor escape sequences through. Only unsetting the variable restores the clamp. Before setting it, add `set -ga terminal-overrides ',*:Tc'` to `~/.tmux.conf`.

**`none` as "no exceptions".** On Linux and WSL, `CLAUDE_CODE_TOOL_MEMORY_LIMIT` sets a memory cap for tool commands, and `CLAUDE_CODE_TOOL_MEMORY_CGROUP_EXCLUDE` (v2.1.246 or later) names the kinds of process excluded from that cap as a comma-separated list, for example `mcp` or `lsp`. Because the variable lists exclusions, `none` widens the cap to every kind of process. The value `all-new` does the opposite and restricts the cap to Bash, PowerShell and Monitor tool commands. Those three remain capped regardless of what the list contains.